**I want to call `query()` from my React component so the `canUseTool` callback can update the UI directly. Will that work?**

No, that code belongs on the server. The Claude Agent SDK spawns the Claude CLI as a subprocess, so `query()` and its `canUseTool` callback (the function that fires when Claude calls a tool such as `AskUserQuestion`) both run server-side. Your browser UI needs a channel to that process.

Anthropic's AskUserQuestion HTML previews demo, written in TypeScript, shows one way to build it. A Node.js server calls `query()`, a React client displays the questions, and a WebSocket connection links the two. Prompts and answers travel from browser to server, and Claude's questions travel from server to browser.